**`durable` on the `CronCreate` tool**

`durable` is an optional Boolean on `CronCreate`, the TypeScript Agent SDK tool that schedules a prompt on a cron schedule. Setting it to `true` requests persistence to `.claude/scheduled_tasks.json` so the job survives restarts.

```json
{ "cron": "0 9 * * 1", "prompt": "Review open tasks", "durable": true }
```

Durable scheduling isn't available in every session. Where it is unavailable, Claude Code accepts `durable: true` but creates the job session-only. Read the `durable` field in the output to learn whether the job persisted.